**Q: My build of the Claude Code VS Code extension has no `claude` binary for my platform. What now?**

Install `claude` separately, then set `claudeCode.claudeProcessWrapper` to that binary. This startup setting names the executable that the Claude Code VS Code extension uses to launch the Claude process, and it has no default value.

```json
"claudeCode.claudeProcessWrapper": "/usr/local/bin/claude"
```

When the extension build does bundle a binary, the bundled binary's path is passed to your executable as its first argument. Setting the wrapper also changes other behavior: for example, conversations can start in a different permission mode, and terminal and tab access is unavailable.